Colons are stripped by `tr -d :` and capitals are lowered by `tr A-F a-f`, so what remains is a run of 64 lowercase hexadecimal characters. That value is the SHA-256 fingerprint of the certificate authority (CA) certificate of a Claude Enterprise MCP tunnel install, and you look for its match under **Certificates** on the tunnel's page. The Helm, Docker Compose and own-certificate commands for release 3.0.0 or later all finish this way, as the last of them shows:

```bash
openssl x509 -in ca.crt -noout -fingerprint -sha256 | cut -d= -f2 | tr -d : | tr A-F a-f
```